"Channels Claude can search" is an admin setting for Claude Tag, added in the Claude Code 2.1.283 release. It limits Claude's Slack search to public channels that Claude has been added to. The setting can be applied at three levels: per organization, per workspace or per channel.